**I made a deck with Claude a while ago and can't remember which chat it was in. Where do these end up, and how do I copy or remove one?**

In Claude Desktop on third-party (3P), all of your designs and decks from the Design and Slides features are listed under **Artifacts** in the sidebar, so you don't need the original chat to find one. From there:

- **Export**: open the design or deck and click **Export**.
- **Copy**: open it, click its name, and click **Duplicate**.
- **Delete**: right-click it in the list and click **Delete**.

Exporting and copying start from the opened item, while deleting starts from the list.